A developer improving a Claude assistant for warehouse inventory questions closes her laptop on Friday mid-experiment. On Monday she starts a new session and dreads reconstructing where things stood from a pile of result files.

The `/claude-api hillclimb` eval loop, which changes an app and re-scores it round by round, maintains one file for this moment. `narrative.md` holds the current status table of all rounds and a short paragraph on which variant is winning and why. If she has the full eval report viewer, its NARRATIVE panel renders that file. Without the full viewer, `narrative.md` is the file to open directly. Either way, keeping it current after each scored round means that she, or a resumed session picking up the loop, can read the state of the run at any point in one screen.